**Claude Science in Claude: where code runs**

Claude Science (beta) in Claude is used in a chat instead of in a separate app, and its code runs in the cloud by default. In the cloud, data loaded in memory may be cleared sooner when a chat is idle. Files aren't deleted when this happens, but Claude may need to rerun code to load the data again. On Team and Enterprise, some features, like searching scientific databases and connecting to remote compute, may not be available for an organization.